Mobile app restriction, a setting on Claude's Team and Enterprise plans, has three options that govern mobile use of a work account. No restriction lets Claude for iOS, Claude for Android, Claude for Intune, and Claude in mobile browsers all work. Block unmanaged apps blocks Claude for iOS, Claude for Android, and mobile browsers, but Claude for Intune keeps working. Block all mobile apps blocks all four. Claude Duet's mobile apps are treated like Claude for iOS and Android, so either block option blocks them as well.